**If I send the `thinking-binding-controls-2026-08-01` beta header, every silent loss of Claude's earlier reasoning gets reported, correct?**

Four of the five causes get reported. On the Claude API, reasoning from earlier turns can disappear with no error through the `"drop_block"` setting, a batch item, a model switch, or a move to another account, and with that beta header each of these leaves an entry in `input_transformations`. The fifth cause is your own code sending no thinking back. That one leaves no entry, even with the header, so entries alone can't rule it out. To catch it, inspect the request bodies your app sends to a model with preserved thinking, such as `claude-sonnet-5-6`, and confirm that they hold `thinking` blocks.